**We haven't picked a cloud yet. If I build on the Claude SDK's tool runner with plain Messages requests, which platforms stay open to us?**

Seven platforms support that combination. The tool runner, the SDK helper that runs your tools when Claude calls them and manages the request/response cycle, works with the Messages API for all models on:

- Claude API
- Claude Platform on AWS
- Amazon Bedrock
- Amazon Bedrock (bedrock-runtime)
- Claude Models on Google Cloud (Anthropic managed)
- Claude Models on Google Cloud (Google managed)
- Microsoft Foundry

Its status is beta on each of them. The choice narrows if you later add Managed Agents, because tool runner support for that API covers only the Claude API and Claude Platform on AWS, also in beta.